**Choosing a multiagent type in Claude Managed Agents**

The optional `multiagent` parameter of Create Agent (`POST /v1/agents`, beta header `managed-agents-2026-04-01`) configures multiagent orchestration and comes in two types. Anthropic recommends `multiagent_20261001` over `coordinator`, so start there for a new agent.

**What `coordinator` offers.** The session's primary thread orchestrates the work by spawning session threads, and each thread runs an agent taken from a single roster called `agents`. That roster has 1–20 entries. An entry can be an agent ID string, a versioned `{"type":"agent","id","version"}` reference, or `{"type":"self"}`, which permits recursive self-invocation.

**What `multiagent_20261001` offers.** Three members are switched separately, each with `type: "enabled"` or `type: "disabled"`:

| Member | Controls | Default |
|---|---|---|
| `advisor` | consulting an advisor model | disabled |
| `subagents` | spawning session threads | enabled |
| `workflows` | starting workflow runs | enabled |

Any object you send must include its `type`.

**If you want an advisor.** An advisor is a model that the primary thread can consult mid-turn, and both types support one in different places. Under `coordinator` it is a roster entry, `{"type": "advisor", "model": ...}`. A roster allows only one, it takes the roster name `anthropic.advisor`, and its model must be a Claude model ID permitted as an advisor for the agent's own model. Under `multiagent_20261001` it is a member of its own that you must turn on, and an enabled advisor has to name its `model`:

```json
{
  "multiagent": {
    "type": "multiagent_20261001",
    "advisor": {"type": "enabled", "model": "<advisor-model-id>"}
  }
}
```

On create, this body leaves `subagents` and `workflows` enabled, since both take their defaults. Writing `{"type": "disabled"}` for `advisor` gives the agent no advisor.